**Can I test Continue with Claude sign-up against the live server behind my connector listing?**

The prerequisites call for a test server instead. For the beta sign-up-from-connector flow, that means a copy of your connector and of its authorization server, one that your listing doesn't use. There is a people requirement as well. Testing and review need someone who is an Admin in the Claude Console and who also manages your connector's listing on claude.ai, using the same Claude account in both places. If one colleague administers the Console and a different one manages the listing, arrange for a single account to hold both roles first.